A data engineer is asked to confirm a quarterly sales number in an earnings report and wants the exact request that retrieved it. The appendix of the report template in the S&P Global plugin's earnings-preview-beta skill (anthropics/financial-services) records that request. A raw quarterly figure is labeled S&P Capital IQ and followed by the full data call, with placeholders filled in for the ticker and the fiscal period:

```
get_financial_line_item_from_identifiers(identifier='[TICKER]', line_item='revenue', period_type='quarterly', period='[Q# FY####]')
```

Other quarterly rows follow the same pattern and change only `line_item`: the template shows `diluted_eps` for diluted earnings per share and `gross_profit` for gross profit. These entries sit in the Source & Derivation column under the Quarterly Financials group, so the engineer can read the ticker, line item and period directly from the citation.